**Q: I'm new to this. In a claude-code-playground entry, where do I say that people need an account and some environment variables before they can try it?**

That goes in the "Run it" section of the entry README. The template in Anthropic's claude-code-playground repository splits that section into two parts. **Requirements** comes first and covers accounts, environment variables and anything else needed that is not already in the README's Dependencies table. If the entry uses environment variables, the template asks for a `.env.example` file to go with them. **Steps** follows as a numbered list:

```
**Steps:**

1. ...
2. ...
```

Runtime and build dependencies are left to the Dependencies table further down the README.